Six countries were approached when the International Rescue Committee (IRC) set out to address a need for data visualization that spanned sub-Saharan Africa. The first of them to volunteer was Burkina Faso, according to Kristy Crabtree, who leads technology for programs globally at the IRC. That broader regional need was the origin of the IRC's Burkina Faso pilot with Claude, which she described in a Q&A published by Anthropic.